**Do I send `"drop_block"` only once?**

*I got past the Claude API's "bound to a different conversation" 400 on Claude Fable 5.1 by sending `"drop_block"`. My code is fixed now, so I figured the conversation is repaired and I can leave the setting out.*

One request isn't enough. The API keeps no memory of `thinking.block_binding.prefix_mismatch_behavior` from one request to the next. The value `"drop_block"`, which discards thinking blocks that fail the preserved-thinking prefix check, has to go on every later request in that conversation, along with the beta header `anthropic-beta: thinking-binding-controls-2026-08-01`.

Fixing your code doesn't rewrite saved histories either: a stored conversation still contains the change. Save the setting alongside that conversation so it applies on resume. It can come off when the history no longer holds the invalid blocks.